**Making Claude ask before it uses a simulator**

To be asked before Claude uses a simulated device you haven't explicitly allowed, run the session in a permission mode such as **Manual**. The choice matters because one mode in Claude Code Desktop might skip the request, letting Claude drive the device and capture screenshots, which are sent to Anthropic, with no prompt beforehand. That mode is Bypass permissions mode, and the behavior concerns the iOS Simulator pane, in public beta on macOS.